The nightly test for a museum tour-guide chatbot turns red with a 400 saying that a block is bound to a different conversation. Yesterday it returned 200. What does each outcome mean?

The test runs on Claude Fable 5.1. It compacts old turns through the Claude API, then sends the compaction block, a kept turn and a new user message with `thinking.block_binding.prefix_mismatch_behavior` set to `"error"`. The betas are `compact-2026-09-04` and `thinking-binding-controls-2026-08-01`.

Yesterday's result was a pass if the `input_transformations` array was also empty. Status 200 plus an empty array means no thinking block was dropped or failed the prefix check, the comparison of resent thinking with the conversation that produced it.

Today's 400 means a block did fail. The error message begins with the path of the first block that failed, so read it to locate that turn. Then look for an edited kept message or a changed `system` or `tools`.